`/modernize-review-pane` opens the business-rule review deck in the Code Modernization plugin's early-access live progress pane.

```
/modernize-review-pane [flagged|p0|all] [filter]
```

The default, `flagged`, selects the P0 rules that have a defect, an SME note or less than High confidence. The filter matches an id, a domain, a title or a cited file. It should not be confused with `/code-modernization:modernize-review`, the plugin command that asks its questions in pop-ups and works without the pane.